`tasks/get` returns the state of a task in the Model Context Protocol (MCP) proposal SEP-1686, created on 2025-10-20. The requestor, the party that attached the task to a request, passes `taskId` in `params`:

```json
{
  "jsonrpc": "2.0",
  "id": 3,
  "method": "tasks/get",
  "params": {
    "taskId": "786512e2-9e0d-44bd-8f29-789f320fe840",
    "_meta": {
      "modelcontextprotocol.io/related-task": {
        "taskId": "786512e2-9e0d-44bd-8f29-789f320fe840"
      }
    }
  }
}
```

The example response in the proposal contains `taskId`, a `keepAlive` of 30000, a `pollFrequency` of 5000 and a `status` of `"submitted"`. SEP-1686 is a historical record of the experimental tasks feature in the `2025-11-25` specification.